**Getting paused code running again on the Claude API**

A script written by a model such as `claude-opus-5-6` stops when it calls one of your tools through programmatic tool calling, a feature that needs code execution tool version `code_execution_20260120` or newer. To restart it, send another Messages request that replays the whole conversation and ends with your `tool_result` in a user message. The replayed assistant turn keeps its text, the `server_tool_use` block holding the code, and the tool call with `caller`, which records what made the call. This follow-up is the continuation request. Its assistant turn, as a Python SDK message with the code abbreviated:

```python
{"role": "assistant", "content": [
    {"type": "text", "text": "I'll query the purchase history and analyze the results."},
    {"type": "server_tool_use", "id": "srvtoolu_abc123",
     "name": "code_execution", "input": {"code": "..."}},
    {"type": "tool_use", "id": "toolu_def456", "name": "query_database",
     "input": {"sql": "<sql>"},
     "caller": {"type": "code_execution_20260120", "tool_id": "srvtoolu_abc123"}},
]}
```